An agent that needs a customer's files, MCP (Model Context Protocol) tools or internal systems has two paths in Claude Managed Agents for Amazon Bedrock, which Anthropic announced in public preview. Files can be mounted from the customer's Amazon S3 bucket. Tools and internal systems are reached through a component that keeps the credentials and enforces customer-defined IAM roles, and that component is AgentCore Gateway.